Claude Haiku 5.5 shares its tokenizer with Claude 4.7 and later models. A tokenizer is the component that splits text into the tokens a model counts. With this one, identical input text yields approximately 30 percent more tokens on Claude Haiku 5.5 than on Claude Haiku 4.5, and the precise increase varies with the content. The Messages API format is unaffected: requests, responses, and streaming events have the same shape on both models.